No initialization step is needed to run the Promptfoo classification evaluation in Anthropic's claude-cookbooks repository, which means this command can be skipped:

```
npx promptfoo@latest init
```

The reason is that the `evaluation` directory already contains an initialized configuration. That configuration sets out five things, namely prompts, providers, tests, a transform and the output file path, and it orchestrates the whole evaluation. Its filename is `promptfooconfig.yaml`.